**Q: What does CMEK mean? I keep seeing the acronym in connection with Claude.**

CMEK is short for customer-managed encryption key. It is an optional Anthropic feature that changes whose key protects certain data in Claude. Your organization provisions an encryption key of its own, and Anthropic then uses that key to encrypt certain data, such as your team's chats, projects, and files. Without CMEK, that data is covered by the default encryption Anthropic provides.

The key is created in your organization's own AWS KMS, Google Cloud KMS, or Azure Key Vault, and it stays under your full control. Eligible organizations on Claude Enterprise plans and on the Claude Platform can use the feature.